Elicitation in the Model Context Protocol (MCP) 2026-07-28 specification lets a server ask a user for information through the client, and it places four security expectations on clients. One is mandatory: clients MUST clearly indicate which server is requesting the information. Three are recommendations: clients SHOULD implement user approval controls, SHOULD allow users to decline elicitation requests at any time, and SHOULD present each request so that it is clear what information is being requested and why.